A solo founder maintains separate small agents for refunds and profile changes, each with its own prompt file. Each does only a few backend calls, and he wonders whether they need to be separate at all.

The single loop plan in the support-desk example of Anthropic's single-agent-loop-kit repository faced two subagents like these and gave both the verdict `fold`, meaning their work moves into the main agent. In the "as-tool" example run, audited 2026-10-09, the plan described returns as "A four-step procedure over three API calls with nothing that needs its own context." It described account as "Two sentences of prompt over three API calls."

The trace figures supported this. Returns read about 2,700 input tokens per call and appeared in 25% of traces; account read about 1,060 and appeared in 15%. Both verdicts carried high confidence.